**The 400 error for a trailing assistant message**

The Claude API returns a 400 error when a request to a Claude 4.6 or later model, or to Claude Mythos Preview, closes with a prefilled assistant message. A prefill is a partial reply that the developer writes so that Claude continues it. The restriction covers the last assistant turn and no other position. A conversation can still carry assistant messages earlier in its history, between user turns, and those messages do not cause the error.